A physiotherapist has filmed herself on her phone explaining three shoulder exercises. She has never opened a video editor, and she would like to describe what she wants in ordinary sentences and get back something she can still change later.

AI Producer by OpusClip is a connector listed in the Claude marketplace on claude.com, under the line "Edit videos with AI". According to its listing, it lets users create an editable talking-head video in chat. A talking-head video is one in which a person speaks to the camera, which describes her footage.

The word "editable" matters for her, since the listing describes a result that can be refined further before export. To get started, she finds AI Producer by OpusClip in the Claude marketplace and uses the "Add to Claude" link, which opens in a new tab.